Auditing an account, reviewing creative fatigue or wasted spend, and pulling reports are tasks that one Claude marketplace plugin covers for Facebook and Instagram ads. It also handles audiences, lead forms and changes to campaigns, with the work done through Markifact. In the Meta Ads by Markifact plugin, the component meant for these tasks is named meta-ads.